**The Connectors menu in a Claude chat**

The Connectors menu selects which connected services Claude may use in a conversation. To open it, click the "+" button in the lower left of the chat or type "/", then hover over "Connectors" and toggle on the services wanted for that conversation. Claude uses them when they're relevant to a request. With Linear connected, asking "Create a new issue for the login bug" has Claude create the issue in the Linear workspace. A service connected on Claude or Claude Desktop is available at the next login on Claude for iOS or Android.